Owen has inherited a folder of browser tests from a contractor who left last month. He manages the product, reads a little code, and cannot tell what one long test is checking or why the tool behaves as it does. He needs an explanation and is not yet asking for changes.

In the Cypress plugin for Claude, that request matches the `cypress-explain` skill. It explains Cypress tests of both kinds, E2E (end-to-end) tests and component tests, and it answers questions about Cypress use and behavior. The skill is meant for cases where a user asks to explain how a test works or how Cypress works. Owen can share the long test and ask Claude how it works, then follow up with general questions about Cypress. Creating, updating or fixing tests belongs to a different skill in the plugin, `cypress-author`.